Choosing a model and an effort level for every new conversation can be handed to a router in the unified Claude experience. At eligible Claude Enterprise organizations whose admins have enabled it, both settings are selected for each new chat automatically. The router that does this was released in beta on December 14, 2026, and its name is Auto.